**Can someone give me a prompt I can paste into Claude Cowork to prep next week's meetings?**

Point Claude at a folder for the week, such as `Planning / Week-of-2026-04-27`, connect the tools you want it to use, and paste this:

```
Look at my calendar for next week. For each meeting, pull the context: the last time we met, related Slack threads, attached or mentioned docs, and open items I owe them. Draft a one-paragraph agenda for each and flag the three I most need to prep for. Write it all to a single week-ahead doc for Sunday night.
```

It asks for four kinds of context per meeting, a one-paragraph agenda for each, a top three to prepare for, and a single output document. The Productivity plugin is not required.